**The key exists, but Anthropic cannot be added to it**

An administrator with the right to set IAM policy may still be unable to grant Anthropic's service account access to a Google Cloud KMS key meant for Claude's customer-managed encryption keys (CMEK). Adding an exception at the project level clears the block, and so does allowing Anthropic's Cloud Identity customer ID after asking Anthropic for it. These fixes apply when the cause is domain restricted sharing, enforced by the Google Cloud organization as `constraints/iam.allowedPolicyMemberDomains`.